**How a morning brief can start the 7-day clock in Claude Tag**

A Slack member with no Claude account gets 7 days of organization-billed DMs with Claude, and a button can begin that period. Selecting **Start** in Claude's first greeting begins the 7 days if they aren't already running and schedules a morning brief plus an end-of-day wrap. Both draw only on Slack, and their cost goes to the organization within the same time, spend, and session limits. Selecting **No thanks** schedules nothing and leaves the clock unstarted until the member messages Claude later. These buttons belong to Claude Tag's daily brief offer, which the greeting can include.